Self-documenting configuration parameters carry their reasoning in comments, and scripts in an Agent Skill should be written with them:

```python
# HTTP requests typically complete within 30 seconds
# Longer timeout accounts for slow connections
REQUEST_TIMEOUT = 30

# Three retries balances reliability versus speed
# Most intermittent failures resolve by the second retry
MAX_RETRIES = 3
```

Each Python constant here is justified, which avoids "voodoo constants" (Ousterhout's law), meaning unexplained magic numbers such as `TIMEOUT = 47` or `RETRIES = 5`. An author who doesn't know the right value cannot expect Claude to determine it.